Monthly billing at a discounted rate replaces annual billing when a research group takes up scientist pricing in the middle of a prepaid year of Claude Team. Suppose a verified principal investigator manages a Team plan that is billed annually and is several months into its term. The plan does not stay on its annual cycle; it moves to monthly invoices at the lower price once the investigator applies the Claude Team plan for scientists discount.